Halfway through a rehearsal, the backup step for a library's interlibrary-loan agent can't run, because the freshly provisioned admin laptop lacks a command-line tool that the step calls. The developer wants a short checklist so the real night goes differently.

The machine that runs an upgrade of self-hosted Claude Managed Agents needs two things on any platform. One is the new release's archive, which comes as a `.tar.gz` file. The other is `age`, an encryption tool available from https://age-encryption.org, which the backup commands use. Its version must be 1.4.0 or later, so an older copy already on the machine has to be replaced.

Deployments on Kubernetes add a third requirement, `pg_dump`, at the same major version as the database server. All of these belong on the machine where the upgrade is run.